Late on a Friday, a graduate student named Yuki finishes a literature-survey run with Claude Managed Agents and wants to put the session away from her terminal. She starts composing a JSON payload and cannot work out what belongs in it.

Nothing does. Archive Session, part of the Managed Agents beta on the Claude API, takes the session ID in the URL path, and the curl pattern sends no request body:

```bash
curl https://api.anthropic.com/v1/sessions/$SESSION_ID/archive \
    -X POST \
    -H 'Content-Length: 0' \
    -H 'anthropic-version: 2026-10-21' \
    -H 'anthropic-beta: managed-agents-2026-04-01' \
    -H "Authorization: Bearer $ANTHROPIC_API_KEY"
```

Yuki sets `SESSION_ID` to her session's ID and `ANTHROPIC_API_KEY` to her key. The `-X POST` flag selects the method, and `Content-Length: 0` declares the empty body. A 200 response returns the session as a `BetaManagedAgentsSession` object.